Someone who wants money back for a Claude subscription first needs to know whether one of three grounds applies: the Consumer Terms of Service expressly allow the refund, a law requires it, or the case involves fraud. Outside those grounds, the charge stands. This is Anthropic's general refund rule for paid Claude plans, under which every payment counts as non-refundable unless one of these exceptions covers it.